**Body fields for `/v1/oauth/revoke`**

`https://auth.claude.com/v1/oauth/revoke` accepts a POST that ends a Linked billing connection (Claude Platform OAuth, beta). The JSON body carries `connection_id`, the `ocon_…` ID that you stored at linking, plus three client authentication fields: `client_id`, `client_assertion_type`, and `client_assertion`, your app's JWT. This Python sample uses `httpx2`, which comes with the Anthropic SDK, and reads the JWT from the file that `CLIENT_ASSERTION_FILE` names.

```python
import os
from pathlib import Path

import httpx2

jwt = Path(os.environ["CLIENT_ASSERTION_FILE"]).read_text().strip()

response = httpx2.post(
    "https://auth.claude.com/v1/oauth/revoke",
    json={
        "connection_id": "ocon_01HV9Z",
        "client_id": "clid_01ABcDeFgHiJkLmNoPqRsTuV",
        "client_assertion_type": "urn:ietf:params:oauth:client-assertion-type:jwt-bearer",
        "client_assertion": jwt,
    },
    timeout=10,
)
if not response.is_success:
    raise RuntimeError(f"Revoke failed: {response.status_code} {response.text}")
```